The PostHog connector is listed on the Claude marketplace at claude.com, where it carries an "Add to Claude" option. It links Claude to PostHog so that a user can work with product data through natural conversation. The listing sums up its job in one line: "Query, analyze, and manage your PostHog insights".